**Q: We want our own staff, and not Anthropic's, to do the human reviewing on Claude Platform. What unlocks the option to disable Anthropic's review?**

Accepting the terms for Enterprise Frontier Safeguards (EFS, currently in beta) unlocks it. Once the terms are accepted for your organization, an Organization Admin is able to turn off Anthropic Human Review. In a workspace that uses EFS, Anthropic Human Review is always off, which makes your organization responsible for reviewing any Safety Cases that Anthropic sends you. Be aware of one lasting side effect on Claude Platform: turning off Anthropic Human Review for a workspace turns on Access Transparency there, which records Anthropic personnel access to covered data and can't be switched off later.